Three colleagues on a product team discover they have each researched the same customer question separately this quarter. Sejal Parikh, Staff Product Manager at HubSpot, described how her team avoids that while working with Claude Cowork. They keep a team-level context repository, one place that holds customer insights, decisions, data analysis, RFCs, and key Slack threads. Any team member, or any agent, can pull from that same source instead of redoing the research. Parikh also recommends running agents in parallel for the heavy lifting. She gave two reasons: it saves time, and it keeps your own context window clean.